Suppose an administrator needs Claude to reach the same tools in five Slack channels, or wants a pipeline to hand each team its tools. Later the administrator may need to revoke what one channel or workspace was given, or to reword the instructions that go with a set of tools. Each of these needs points to a Bundle, the named set of access in Claude Tag, which Claude Enterprise organizations can work with through the beta Claude Tag API.